**An instruction turned out wrong halfway through a session**

An agent on the Claude API was told ten turns ago to answer in French, and now English is needed. Rewriting or deleting that old entry looks tidy but costs the prompt cache for everything from that point forward. On models with preserved thinking, it also invalidates all later thinking blocks, so the API can return a 400 error. Leave the French instruction where it is and add a fresh `role: "system"` entry to `messages` stating the new language. Appending is the way to revise a mid-conversation system message.